A grader in a Claude API eval that rejects answers an auditor considers acceptable could be defective, or it could reflect a reason that only the eval's author knows. Authors almost always hold context that explains choices which look odd from outside. The auditor therefore describes what was seen and proposes a possible change instead of declaring an error. Observations and suggestions are the form that reported eval audit findings take.